# Questions and answers: people in Claude for Government Compliance API events

**Does a sign-in event say who signed in?**
Yes. Whenever one of your own users performs an action, sign-ins included, `actor.user_id` and `actor.email_address` name that user.

**An event has `anthropic_actor` as its actor type and no name. Is data missing?**
No. Actions taken by Anthropic personnel or automated systems are reported as `anthropic_actor`, and the absence of an individual identity is by design.

**How does a SIEM link an event to someone in the agency directory?**
Every `user.*` event has two top-level fields for the user the event concerns, so no separate lookup is needed:

```json
"user_id": "usr_00000000-0000-0000-0000-000000000000",
"user_email": "person@agency.example.com"
```

`user_id` is the Claude for Government user ID, written in the same `usr_` format as `actor.user_id`.

**A user's email address has changed. Which address does an earlier event show?**
`user_email` holds the address the user had at the time of the event.

**Do those two fields always repeat the actor?**
They don't. They describe the user the event is about, and the `actor` block describes whoever performed the action. An administrator acting on another person's account is a case where the two differ.

**Once a user is identified, can the API show what that person asked Claude?**
It cannot. The Claude for Government Compliance API returns only governance and audit events. It gives no access to conversation content, files, or anything users type into Claude.